**Who vouches and who acts: issuers and service accounts in Workload Identity Federation**

Workload Identity Federation (WIF) on Claude Platform separates the party that signs a workload's identity token from the identity that the workload assumes. The Claude Admin API models these as two resources, and a federation rule binds one to the other.

The *federation issuer*, recognizable by its `fdis_...` ID, registers an OIDC identity provider with your organization. Its `jwks` field tells Anthropic how to obtain that provider's signing keys. The field is a discriminated union, meaning that `type` selects which shape the object takes:

- `{"type": "discovery"}` suits a provider that publishes `/.well-known/openid-configuration` at its issuer URL.
- `{"type": "explicit_url", "url": "..."}` names a JWKS endpoint directly.
- `{"type": "inline", "keys": [...]}` carries the key set in the request, for a provider that cannot be reached from the public internet.

The *service account*, with an `svac_...` ID, is the non-human identity that a federated token acts as. When you create one through the Admin API, give `organization_role` the value `developer`. An individual account is addressed at `/v1/organizations/service_accounts/{service_account_id}`, where `GET` reads it and `POST` updates it.

Workspace membership limits where that identity can operate. Federated tokens can act in a workspace only after the service account is a member there. Membership in the organization's default workspace is implicit for every account. Any other membership is explicit and is handled through the subresource `/v1/organizations/service_accounts/{service_account_id}/workspaces`, using `GET` and `POST`. Removing a membership takes a `DELETE` that targets `.../workspaces/{workspace_id}`.